Dark blue #17365D with white bold text for section headers, light blue/gray #D9E2F3 with black bold text for column headers, and light gray #F2F2F2 for statistics rows form the default color scheme of a peer-comparison spreadsheet. The matching default typeface is Times New Roman, at 11pt in data cells and 12pt in headers. A user's own font choice or template takes the place of any of these values. They come from the optional Excel formatting checklist of the comps-analysis skill, found in the market-researcher plugin of anthropics/financial-services on GitHub.